Two retries of the same refused Claude API request, both sent to another model, can be billed differently. One is charged at cache read prices, a rate that depends on the model, so no single figure covers every case. The other gives up the credit and costs the normal price. The difference is whether the request included the token from the refusal, passed as `fallback_credit_token`. That pricing rule belongs to fallback credit, a Claude Platform feature in beta behind the header `fallback-credit-2026-07-01`.